**Shell script, `ant` CLI, manual thinking budget. What's the syntax for the interleaving beta?**

Run `ant beta:messages create`, name the header with `--beta`, and supply the Claude API request body as YAML through a heredoc. The body carries `model`, `max_tokens`, `thinking`, `tools` and `messages`. Interleaved thinking lets Claude reason between tool calls, and manual extended thinking (`type: enabled` with `budget_tokens`) needs this header to get it.

```bash
ant beta:messages create --beta interleaved-thinking-2025-05-14 <<'YAML'
model: claude-sonnet-4-6
max_tokens: 16000
thinking:
  type: enabled
  budget_tokens: 10000
tools:
  - name: database_query
    description: Query the product database.
    input_schema:
      type: object
      properties:
        query:
          type: string
          description: The database query.
      required:
        - query
messages:
  - role: user
    content: "Which product has the lowest stock?"
YAML
```

On Claude Sonnet 4.6, the model in this command, the header works but is deprecated.